Brewery software that drafts batch schedules relies on a lead agent with three helpers, covering ingredients, tank availability and labels. A developer adds a fourth helper for keg deliveries by sending just the newcomer, and afterward the lead agent knows only that one.

Claude Managed Agents (beta) keeps these helpers in `predefined_agents` lists, found under `subagents` and `workflows` in an agent's `multiagent` block. When the stored block and the update both have the `multiagent_20261001` type, settings that the update omits keep their stored values, so it is easy to expect lists to accumulate too. They don't. A `predefined_agents` list that is sent replaces the stored list in full.

To add the delivery helper, send a list holding all four agents. To leave the helpers alone while changing something else, omit `predefined_agents` from the update. Sending the list also sets each referenced version again.